**`skill_id` for the two kinds of skill**

`skill_id` identifies a skill, a reusable package of expertise, in a Claude Managed Agents (beta) agent's `skills` array. For a pre-built Anthropic skill covering PowerPoint, Excel, Word or PDF tasks, it holds a name such as `xlsx`. For a custom skill created in your organization via the Skills API, it holds the ID from that API. In TypeScript:

```ts
skills: [
  { type: "anthropic", skill_id: "xlsx" },
  { type: "custom", skill_id: "skill_abc123", version: "latest" },
],
```

`version` is optional on both kinds and defaults to `"latest"`.